A structured spreadsheet that lines up peer companies on operating metrics, valuation multiples and statistical benchmarks is the work product of a comparable company analysis. For teaching Claude to produce one in Excel or spreadsheet format at institutional grade, Anthropic publishes a skill named comps-analysis. It can be found in the anthropics/financial-services repository on GitHub, inside the market-researcher agent plugin.